`allowed_hosts` in a Claude Managed Agents environment with `limited` networking serves two consumers: the `web_search` and `web_fetch` tools, which run on Anthropic's servers, and the sandbox, meaning the session's container. A host added to the list so that the web tools can use it is open to the sandbox as well. Adding `api.example.com` for `web_fetch`, for instance, also makes that host reachable from the sandbox.